# The version field of a server published to the MCP Registry

The MCP Registry is where Model Context Protocol (MCP) servers are published, and each server describes itself in a file called `server.json`. That file must contain a version string in its top-level `version` field:

```json
{
  "$schema": "https://static.modelcontextprotocol.io/schemas/2025-12-11/server.schema.json",
  "name": "io.github.username/email-integration-mcp",
  "title": "Email Integration",
  "description": "Send emails and manage email accounts",
  "version": "1.0.0",
  "packages": [
    {
      "registryType": "npm",
      "identifier": "@username/email-integration-mcp",
      "version": "1.0.0",
      "transport": {
        "type": "stdio"
      }
    }
  ]
}
```

Two rules govern the value over time. Every publication of the server needs a version string of its own, so a string that has been used once cannot be used again. A published version is also fixed: neither the string nor the rest of the metadata can be edited afterwards. Correcting a `title` or `description` therefore takes another publication under a new version.

The format is more flexible. Semantic versioning, the scheme defined at semver.org, is the recommended choice, but the registry accepts other formats too. The exception is a string that looks like a range of versions, which is prohibited.

Format matters because of sorting. At publication time the registry tries to read the version as a semantic version, uses the result to order it among the server's versions, and marks it "latest" if that is appropriate. When the string cannot be parsed as a semantic version, the registry always marks it "latest".

The MCP Registry is currently in preview, which means breaking changes or data resets may happen before general availability. Problems can be reported at github.com/modelcontextprotocol/registry/issues.